Mr. Okafor teaches history and asked Claude for a timeline diagram of the events he is reviewing before a lesson. The first version leaves out a treaty he cares about, and his instinct is to open a new chat and rewrite the whole request from scratch.

Starting over isn't necessary. With a diagram, chart, or interactive visual that Claude built in a conversation, he can ask follow-up questions and have Claude adjust it as the conversation goes on. He might type, "Add the treaty, and explain why these two events sit so close together."

The visuals are generated using HTML and SVG, which is what makes this back-and-forth possible. The feature, custom visuals in chat, is in beta on Claude web and desktop.